**Which organization issued the credential?**

A credential from your internal organization is one cause to rule out when the Claude API answers your request for the newest list version with a 404 or with nothing in `data`. After that, confirm both approval to offer Enterprise Frontier Safeguards (EFS) and acceptance of the EFS terms, since downloading the EFS eligibility list depends on the pair. A lingering error or an empty list goes to your Anthropic account team. These checks don't apply if your customers apply to Anthropic directly, because you don't receive the list in that case.